**Free savings are done. Lower effort or upgrade the model next?**

*Caching and batching are in place on our Claude API workload. I'm ready to trade some intelligence for cost and need a starting point.*

It depends on whether your model has a newer version. If it does, test that upgrade on your own tasks before anything else. In Anthropic's coding tests most upgrades cost less per solved task, but a newer model can raise or lower your cost per task, so measure before switching. If no newer version exists, begin with an effort sweep: run the workload on your current model at several effort levels and compare cost and quality. After a model change, audit your prompts again.